The CA revocation step, run while removing one install of a Claude Enterprise MCP tunnel, covers only certificate authorities (CAs) that nothing else needs. Two groups stay: every CA whose fingerprint you recorded for a remaining install or added host, and any new CA that one of them still has to move to. The departing install's other fingerprints go to an Owner, who matches and revokes them under **Certificates**. Revoking a CA still in use makes requests fail immediately.